**Sizing an agent's environment for long builds or image generation**

Long builds and image generation are Anthropic's examples of compute-heavy agent work, the kind that needs sufficient CPU, memory and capacity. Agents can get those resources when the customer chooses the resource sizing and the runtime image. In Claude Managed Agents, that control comes with self-hosted sandboxes, the feature for running tool execution in a customer-configured environment, released in public beta on May 19, 2026.